**The `version` range check for `<name>@synced` plugins**

The `version` field in a dependency entry is a semantic-version range, and Claude Code checks it for a plugin loaded from claude.ai as `<name>@synced`. For an entry that names a marketplace, the comparison depends on what meets the entry. If the dependency is installed from its marketplace, the range is checked against the installed copy's version. If a claude.ai plugin of the same name meets it, the range is checked against that plugin's `version`. A claude.ai plugin that states no `version` passes.